**Checking the route before planning on automatic refusal rescue**

Whether a declined Claude request can be retried server-side on a second model depends on how the request reaches Claude. Batch jobs cannot have it, since the Batches API refuses the parameter involved. Requests sent through Vertex AI, Amazon Bedrock or Microsoft Foundry cannot have it either. For Claude Platform on AWS, support is not listed in Anthropic's documentation. The parameter behind all of these limits is `fallbacks`, a beta feature of the Messages API.